`refreshTokenIfNeeded()` is a method of the `ZoomWebSocketClient` class in the Zoom plugin's WebSocket guide, part of Anthropic's knowledge-work-plugins repository. It fetches a new access token when none has been stored or when the current one is within 5 minutes of expiry. After saving the new expiry time, it closes any existing socket and reconnects with the new token.

```javascript
async refreshTokenIfNeeded() {
  const now = Date.now();
  const bufferTime = 5 * 60 * 1000; // 5 minutes before expiry

  if (!this.tokenExpiry || now >= this.tokenExpiry - bufferTime) {
    const { accessToken, expiresIn } = await getAccessToken(
      this.accountId, this.clientId, this.clientSecret
    );
    this.accessToken = accessToken;
    this.tokenExpiry = now + (expiresIn * 1000);

    // Reconnect with new token
    if (this.ws) {
      this.ws.close();
      await this.connect();
    }
  }
}
```